**How should I decide between the tool search tool and `tool_addition` / `tool_removal`?**

Ask who makes the choice. Tool search serves discovery: you have a large tool library, only a few tools matter for any request, and Claude finds the ones it needs on its own. Mid-conversation tool changes serve control: your application has decided that the tool set is now different and says so explicitly, with `tool_addition` or `tool_removal` blocks on a `{"role": "system", ...}` message appended to `messages[]`. Hundreds of integrations that Claude should pick from point to tool search; your code taking away a tool after some event points to `tool_removal`. Mid-conversation changes are a Claude API beta, with header `inline-tools-2026-09-15` or `mid-conversation-tool-changes-2026-07-01`, and Claude Sonnet 5 doesn't support them.